A subtitle-translation agent on Claude Sonnet 5.5 fetches a film's dialogue scene by scene. Its developer wants Claude told to keep lines short, and plans to attach that nudge to each fetch.

The nudge fits a turn-scoped system message, which the Claude API clears at the next user message and which needs the beta header `mid-conversation-system-clear-at-2026-08-21`. In a tool loop it comes after the user message that carries the `tool_result` blocks:

```json
[
  {
    "role": "user",
    "content": [
      { "type": "tool_result", "tool_use_id": "toolu_01", "content": "Scene 12 dialogue" }
    ]
  },
  {
    "role": "system",
    "clear_at": "next_user_message",
    "content": "Keep each subtitle to two lines."
  }
]
```

Attaching it to every fetch is the part to drop. Claude Sonnet 5.5 can take the operator's own instructions and reminders for a prompt injection, and ignore them, when they follow every tool result. The developer should send the reminder only at selected points.